**Daloopa: financial fundamentals inside Claude**

Daloopa is a connector listed on the Claude marketplace at claude.com. A connector is an add-on that gives Claude access to an outside service, and this one supplies financial information about companies. Its marketplace entry sums up the offering in one line, "Financial fundamental data and KPIs with hyperlinks," and carries an "Add to Claude" button. Fundamental data means the figures that describe a company's business and finances, and KPI stands for key performance indicator.

The listing says where the figures come from. It describes the data as high quality and as drawn from SEC filings (documents filed with the U.S. Securities and Exchange Commission), investor presentations and any public financial documents. It also describes how the numbers are tied to their origins: each data point is overlaid with a hyperlink to the document it was taken from. The linking is therefore described at the level of the individual figure, not the dataset as a whole.

The entry closes its description with a claim about reliability. It says that Daloopa provides a "zero-hallucination foundation" for any quantitative financial analysis in Claude. A hallucination, in the context of language models, is a statement that a model produces without factual support. The phrase is the listing's own characterization of the connector, and the listing presents no test results or measurements alongside it.